**Q: We paid for this month of our Claude Team plan only a week ago. If we go annual now, do we lose the rest of what we paid for?**

You don't lose it. Switching a Claude Team plan from monthly to annual billing gives you a credit for any unused time on the previous monthly plan. In your case, the remaining part of the month you already paid for is credited, and the annual Team plan starts immediately after confirmation. An Owner or Primary Owner of the plan makes the change, either from the Billing settings or from the /upgrade page, and sees the total cost of the upgrade before clicking "Confirm subscription."